When an analysis depends on software installed on your own computer, Claude Science (beta) can reach that software by running code directly on the machine rather than in a virtual machine. The computer has to be a Windows 11 PC, a Linux computer, or a Mac with Apple silicon, and Team and Enterprise members need their admin's permission first. Expect weaker protection for your files this way: the virtual machine, the default on Mac and Windows, separates code from your other software and from files you haven't added.